A nurse working rotating shifts realizes too late that several relatives have birthdays in the same month, and the gifts push her spending past what she planned. She is tired of tracking such things from memory.

Chase Adams, VP of AI Engineering at Rocket Money, described this kind of burden in a Q&A with Anthropic. In his view, "The best use of AI is carving out the small things you carry in your head and shouldn't have to." His own example was not wanting to remember that three birthdays land in one month and that his budget should flex for it. People do these things in their heads, he said, do them badly, and get stressed by them. Adams said Rowan, Rocket Money's financial assistant built on Claude and reached by text message, can take them off a user's plate.